An API key, a Console login, or a long-lived token from a Pro, Max, Ultra, Team, or Enterprise plan gives Claude Code a sign-in with MCP skills on. With these sign-ins, claude.ai connectors don't load, so only skills from other MCP servers can be used. MCP skills are off for all three if the organization uses zero data retention or customer-managed encryption keys. They are also off if the organization has product feedback turned off.